**Tool results, tool descriptions and access tokens**

Tool results and tool descriptions are two places where an MCP server must never put an access token. The rule applies to MCP servers that accept tokens obtained through workload authorization grants, the signed JWTs that a self-hosted Claude Managed Agents deployment trades at an OAuth authorization server. The server does handle each token, since it verifies or introspects it before acting on a request, but the token stays out of what a tool returns and out of the text that describes a tool.